Skill 2, Risk Assessment and Assumption Analysis, in Anthropic's bio-research plugin applies three mitigations to its example of a single-cell RNA-seq (scRNA-seq) project on enteroendocrine cells. Reframing the project to study known but poorly characterized cells lowers risk from 5 to 3, on a scale where 1 means very likely and 5 means very unlikely. Switching from intestine to liver shortens the validation timeline from 30 months to 18. Adding spatial transcriptomics provides an earlier validation checkpoint at 16 months.